**Finding the right person and the right screen for ZDR terms**

Start by identifying which of your Claude Platform organizations creates user profiles, because one of its admins is the person who agrees to the terms for offering customers zero data retention (ZDR). That admin should read about separating eligible traffic first, as premature acceptance can extend ZDR to customers who don't qualify. The **Platform Zero Data Retention terms** appear in the Verification Portal, in the area called **Programs**.